Map tiles for a hiking app's new region are finally generated, and the route assistant on `claude-opus-5-6` has an unanswered request to pause. The developer is unsure whether the tile report should go in the reply to the pause or in a separate message.

Async tools on the Claude Messages API use one message with separate blocks. The `wait` call gets an ordinary `tool_result` in the next `user` message, and any late results go in that same message. A late result carries the `tool_use_id` of the earlier slow call. The answer to `wait` itself can't be a running result, so it never has `status: "running"`, even when other jobs continue.

```json
{
  "role": "user",
  "content": [
    { "type": "tool_result", "tool_use_id": "toolu_02", "content": "A result arrived." },
    { "type": "tool_result", "tool_use_id": "toolu_01", "content": "Job tiles-14 finished: 820 tiles written." }
  ]
}
```

Here `toolu_02` is the `wait` call and `toolu_01` is the tile job.